**So I've got a few separate analysis scripts in my Claude Code plugin, and I'd love to end up with a single report. Do I have to make one slash command per script?**

No, a single command can run them all. The "Script-Based Analysis" example, `commands/full-audit.md`, in the plugin-dev command-development skill (Anthropic's claude-plugins-official repository) gives each plugin script its own labelled section and passes it the directory argument `$1`:

```markdown
**Security scan:**
!`bash ${CLAUDE_PLUGIN_ROOT}/scripts/security-scan.sh $1`

**Performance analysis:**
!`bash ${CLAUDE_PLUGIN_ROOT}/scripts/perf-analyze.sh $1`

**Best practices check:**
!`bash ${CLAUDE_PLUGIN_ROOT}/scripts/best-practices.sh $1`
```

After the scripts, the prompt asks Claude to analyze all results and create one comprehensive report covering critical issues, performance optimization opportunities, security vulnerabilities and fixes, and an overall health score with recommendations. The command's frontmatter sets `allowed-tools: Bash(*)` and `model: sonnet`.